**Effort-matched projection: the rule and the fallback**

An effort-matched projection prices a Claude model tier's low-effort cell from a token profile that was also taken at low effort. The cost-plausibility screen of a model × effort search requires it. A profile from a different effort overstates the low cell by roughly the effort ratio, and at the screen that overstatement pushes toward excluding a tier, the kind of error that goes unnoticed. If the baseline's own-effort texture is the only profile available, it is discounted by the effort ratio measured in the round-0 diagnostic before the screen's bar is applied.